**Q: The Claude Code Migration Kit blocks the compiler in loops, but tsc is cheap. I assume Claude can find another way to invoke it when it hits the deny?**

It can't do it that way. In Anthropic's Claude Code Migration Kit, `templates/settings.json` denies the expensive commands inside loops: mutating version control, the compiler and long-running test commands. The kit's CLAUDE.md treats a block as the design working and tells Claude to flag a denied command, not route around it. An exception does exist for your case: a cheap typecheck (tsc, go vet) may be promoted into the loop per README Step 4. That swap is made by editing settings.json at a gate, a human sign-off point, and never by routing around a live deny.